Getting Claude API access back early is in the organization's own hands when the block comes from a spending figure it picked. It can increase that figure, up to the usage tier's monthly cap, or remove it. An organization that changes nothing can read the time at which access resumes in the message of the error returned for reaching a self-set spend limit.